Before approving a freshly generated set of voice guidelines, a chief marketing officer asks which parts rest on solid evidence and which are thinly supported.

The guideline template in Tribe AI's Brand Voice plugin for Claude Cowork answers with a "Confidence Scores" table. It rates five sections of the guidelines as High, Medium or Low: Voice Attributes, Messaging Framework, Tone Matrix, Terminology and Language Patterns. Beside each rating sit its basis, which says why the rating was given, and the number of sources behind it.

```markdown
| Section | Confidence | Basis | Sources |
|---|---|---|---|
| Voice Attributes | [H/M/L] | [why] | [N sources] |
| Messaging Framework | [H/M/L] | [why] | [N sources] |
| Tone Matrix | [H/M/L] | [why] | [N sources] |
| Terminology | [H/M/L] | [why] | [N sources] |
| Language Patterns | [H/M/L] | [why] | [N sources] |
```

Reading across a row, she gets the rating, the reasoning and the source count together.